**Step 1a of the Task 5 workflow: extracting charts**

Step 1a of the Task 5 (Report Assembly) workflow in Anthropic's initiating-coverage skill, part of the anthropics/financial-services repository, deals with the chart archive from Task 4. It tells Claude to locate `[Company]_Charts_[Date].zip` and, before proceeding, extract all of its contents into a working directory, with `task4_charts/` given as an example name. Two checks follow the extraction: that 25-35 PNG files came out, and that `chart_index.txt` is present.